**Code Review service and claude-code-action**

The managed Code Review service and the claude-code-action are the two ways Anthropic's AI-native SDLC playbook offers for having Claude review pull requests. The playbook calls the managed service the fastest start: an admin enables it and selects repositories. The claude-code-action runs in the team's own CI. It suits a team that needs control of the pipeline or wants API calls routed through its own cloud agreement, with model calls going through AWS Bedrock, Google Vertex or Microsoft Foundry where needed.